A workload holds a JWT signed by its identity provider and wants to act on Claude Platform as a particular service account. Workload Identity Federation (WIF) allows this when one resource connects the two sides: it references the provider's issuer through `issuer_id`, references the account through `target`, and lists `match` conditions that the JWT has to satisfy before it can mint a token. That connecting resource is the federation rule, recognizable by an ID beginning with `fdrl_`.